**Iteration and refinement**

Iteration and refinement, as Anthropic's AI Fluency Index (February 2026) defines it, means building on previous exchanges to refine one's work instead of accepting Claude's first response and moving to a new task. The behavior was strongly associated with other signs of fluency in the Claude.ai conversations studied. Conversations with iteration exhibited on average 2.67 additional fluency behaviors, roughly double the rate of 1.33 in non-iterative conversations.